After his script for filling registry forms from patient charts keeps producing wrong answers, a hospital data engineer wonders whether the task can be automated at all. Anthropic's Carta Healthcare case study explains why traditional automation attempts at clinical data abstraction, the extraction of registry answers from medical records, often fall short. Volume is only part of the challenge. Clinical documentation is messy, inconsistent and often scattered across multiple systems and formats. Even within one hospital, the "right answer" to a registry question may require interpretation, reconciliation of conflicting notes and a deep understanding of clinical intent. The same complexity, the case study says, keeps purely manual workflows expensive and difficult to sustain.